Suppose a Model Context Protocol (MCP) client and server connect, and just one of them implements a given optional extension. Responsibility for the mismatch falls on the side that has the extension. It is required to fall back to what the core protocol does, or, where the extension is mandatory, to refuse the request with a suitable error. Extension authors are advised (SHOULD) to write down the expected fallback. SEP-2133, dated 2025-01-21 and preserved with Final status, calls this graceful degradation.